Sofía, an infrastructure engineer, has to point one region of a customer's setup at a different storage bucket. The customer has settings in several other regions, and she is unsure whether she must resend all of them to keep them intact.

She does not need to. The customer is a user profile in the Claude API's beta User Profiles API, and its encryption keys and storage buckets for Claude on Google Cloud's Agent Platform are changed with the Update Google-Managed Data Controls endpoint:

```
POST /v1/user_profiles/{user_profile_id}/providers/google/data_controls
```

The call turns a control on or off, or changes the key or bucket set for a region. Controls and regions left out of the request stay as they are, so Sofía sends only the one region's bucket change. A `GET` on the same path then shows the keys, buckets and each region's status.